**Q: The single-agent-loop-kit's skill-removal check scored the same without my skill. I assume the approval I gave for the fold also covers rerunning the full eval without it?**

It does not. In Anthropic's single-agent-loop-kit, that check reruns only the tasks in the skill's own domain, with the skill removed and the tools kept. Taking a skill out changes the prompt that every task sees, so the system you would then keep is the one without the skill, and only one domain's tasks have been run that way. Running the whole eval without the skill is a further paid run that no earlier yes covers. The fold step has the agent put it to the person at the check-in, along with its estimate.